**Two C# enums are now both called `Type`. Which is which?**

*Mapping our v12 names to v13, and I found one in Agents and one in Environments.*

The namespace tells them apart. Both belong to optional beta properties, which keep their enums in the Anthropic C# SDK v13 for Claude API version `2026-10-21`. These two were renamed, not removed:

| v12 | v13 |
| --- | --- |
| `BetaManagedAgentsBashToolConfigParamsType` | `Anthropic.Models.Beta.Agents.Type` |
| `BetaPackagesType` | `Anthropic.Models.Beta.Environments.Type` |

Wherever your code names one of the v12 types, substitute the v13 name from the same row. This differs from required one-value properties, whose enums are gone and which you delete when building an object.